**Browser toolset (Anthropic Python SDK): page content is untrusted**

`browser_toolset_20260801`, used through `client.beta.messages`, lets a model act in a browser through a driver you write, and the pages it visits steer its actions. A page can try to point the browser at internal services, pull files off the host or trigger consequential actions. Treat everything a page returns as untrusted, including titles, URLs, file names and downloaded files: never execute them, store them as trusted or forward them unchecked. URLs reach both the model and your `confirm` approval callback unredacted, with any credentials and `data:` bodies they contain.